# Questions about Claude Code's `bashEditDiff` record

`tool_response.bashEditDiff` tells a Claude Code `PostToolUse` hook which files a Bash command changed in a Git repository. It is in public beta and needs v2.1.269 or later.

**Why is there no record in my permission mode?**
Unless the `bashEditDiffEnabled` setting switches recording on, Claude Code records only in auto mode and `bypassPermissions` mode, and only when it directs Claude to make file edits through Bash. With the setting on, all permission modes are covered.

**Can recording be disabled?**
Yes. Set `bashEditDiffEnabled` to `false`.

**Why did `git stash` produce no diff?**
Git commands that move the working tree, `git stash` and `git checkout` among them, are not diffed. The record sets `skipped` to `true` for them.

**A listed file was not touched by my command. Why?**
Look at `shared`. It is set when a second Bash tool call, a subagent's for instance, ran in the same repository simultaneously, and some entries may come from that call. A file that any other process changed at the same moment can also be included.

**What does `unavailable` mean?**
The diff is incomplete, or Claude Code could not take it.

**Where are `createdFiles` and `deletedFiles`?**
These arrays need v2.1.335 or later, and each is omitted when it would be empty. They hold the paths from `changedFiles`, the list of changed absolute paths, that Claude Code can tell were created or deleted.

**Can a team enforce a rule such as "never edit this folder" with it?**
No. The record is best effort: changes can be missed, size limits can cut it short, and its field shape may change. Its purpose is to show what to review.